The `examples/` directory of Anthropic's GitHub repository anthropics/commerce-agents holds four vertical demos, one for each line of business: `retail/` (ACME), `travel/` (ACME Travel), `telecom/` (ACME Mobile) and `entertainment/` (ACME Tickets). Each demo runs both of the repository's Claude agents over a single catalog. One is the shopping agent, which a business embeds in its app for customers, and the other is the merchant agent, which staff use to run the back office. ACME is a fictional company.